# Decision Guide: Zoom Classic Scopes for Videos, Playlists and Knowledge Base Articles

An app that works with Zoom content has to match each API call to a scope, the named OAuth permission associated with that API. The answers below follow the classic OAuth scopes reference in the Zoom plugin for Claude, kept in Anthropic's knowledge-work-plugins repository.

**Does the app put files into video management?** Choose `video_mgmt_file:write` or `video_mgmt_file:write:admin`. Either one is tied to exactly one API, Upload file for video management.

**Does it list videos?** Choose `video_mgmt_videos:read` or `video_mgmt_videos:read:admin`, described as "View videos information". These also map to one API only, List all videos.

**Does it only display playlists?** `video_mgmt_playlists:read` and `video_mgmt_playlists:read:admin` each cover two APIs, List playlists and List playlist videos.

**Does it change playlists?** `video_mgmt_playlists:write` and `video_mgmt_playlists:write:admin` cover Create a playlist, Update playlist, Delete playlist, Add playlist videos and Delete playlist videos. The two listing APIs are not among them and appear under the playlist read scopes instead.

**Does it read knowledge base content?** This falls outside Zoom Video Management, in the ZoomVirtualAgent category. The scope is `zva:read:km_kbs`, which lets an app view the user's knowledge bases and articles. Its associated APIs are Get article, Get articles and Get sync. Creating, updating or deleting an article is listed under a separate scope, `zva:write:km_kbs`.

As an example, a read-only dashboard that shows videos, playlists and articles maps to these three scopes:

```text
video_mgmt_videos:read
video_mgmt_playlists:read
zva:read:km_kbs
```